# Briefing: the actor and scope of a spend limit row

**Subject.** The `anthropic_effective_spend_limits` data source in the Anthropic Terraform provider returns a list called `items`, and two nested read-only attributes of each row are `actor` and `scope`.

**Actor variants.** `actor` holds one of two structures. `scoped_api_key_actor` has a single string field, `scoped_api_key_id`. `user_actor` has four fields: `deleted`, `email_address`, `name` and `user_id`, the last being the tagged ID of the user.

**User fields in detail.**

- `deleted` is a Boolean that is true only when the underlying account has been deleted.
- `email_address` is the user's email address. It is null if the account has been deleted or is unavailable.
- `name` is the user's current display name. It is null in those same two cases and also when no name has been set.

It follows that a user can show a null `name` with the account still in place, and that null contact fields can come from an unavailable account as well as a deleted one.

**Scope variants.** `scope` comes in seven forms: `organization`, `organization_service`, `rbac_group`, `seat_tier`, `usage_tier`, `user` and `workspace`.

**Selecting members.** To limit the report to specific people, pass their tagged user IDs (`user_...`) in the optional `user_ids` argument. It takes no more than 100 entries, and an empty list matches no one.